The treasurer of a token project wants to understand where his token trades, how deep the liquidity is on each venue, and how prices compare. Trading is spread over several exchanges that run on blockchains, and some orders arrive through routing services.

The dex-analysis component of the Allium plugin for Claude is built for this subject. According to Allium's Claude marketplace listing, it is a methodology playbook for analyzing DEX/AMM trade, liquidity and pricing data on Allium. A DEX is a decentralized exchange, and an AMM is an automated market maker. The playbook covers Uniswap, PancakeSwap, PumpSwap/Pump.fun, Orca, Pendle, aggregators (0x, 1inch), and perp DEXs like Hyperliquid, where perpetual contracts trade. The treasurer relies on it for the method behind his trade, liquidity and price comparisons.